**Scope and lifetime of the `async_tools` setting**

The `async_tools` setting of a Claude Managed Agents (beta) session controls whether the agent can keep working while its tool calls run. It is fixed when the session is created and can't be changed afterward. The setting covers the session's primary thread, its subagents, and the threads of workflow runs. A session created with `{"type": "enabled"}` keeps async tools on in all three places.